A status-code lookup table in a city transit app's trip-explainer covers the familiar values, so a 500 gets retried. A 529 is not in the table, falls into the "unknown, give up" branch, and riders see an error message.

The Claude API has two distinct errors that originate on the service side, and both are retryable:

| Code | Error type | Meaning |
| --- | --- | --- |
| 500 | `api_error` | An issue in Anthropic's service |
| 529 | `overloaded_error` | The API is temporarily overloaded |

The developer adds 529 to the retry branch next to 500. Logging the two under their separate type names is still useful, since `api_error` points to a service issue while `overloaded_error` describes a temporary overload of the API.